**Who got faster loading over SSH, WSL and containers**

Pro and Max subscribers with no mods installed were the group whose long conversations began finishing loading sooner in VS Code windows connected through SSH, WSL or a container. The release note for December 1, 2026 limited the gain to those two plans and to setups free of mods. The change was part of Claude Code 2.1.334 for VS Code remote windows.